Deciding which tool calls need approval is done tool by tool in Claude Managed Agents (beta). Calls that pause to wait for you are answered with `user.tool_confirmation` events from your client. Claude Agent SDK code handled this with `permission_mode` and `can_use_tool` (`permissionMode` and `canUseTool` in TypeScript). The replacement accepts `always_allow`, `always_ask`, or `auto` and is called `permission_policy` (`permissionPolicy` in Java and PHP, `PermissionPolicy` in C# and Go).